Node.js 22.18 or later runs TypeScript files directly, so a new sample program for the Anthropic SDK for TypeScript can be run against the API with plain `node`. CONTRIBUTING.md in anthropics/anthropic-sdk-typescript lays out the steps. The file is added under `examples/` with a shebang:

```ts
// add an example to examples/<your-example>.ts

#!/usr/bin/env node
```

Next come `chmod +x examples/<your-example>.ts` and `pnpm build`, and finally `node examples/<your-example>.ts`.